# Exercises: predicting the next step for a Managed Agents tool call

In Anthropic's TypeScript reference loop for Claude Managed Agents (beta), `calls` stores tool-call events by ID and `states` stores each call's confirmation result or `"closed"`. Two further collections, `seen` and `tasks`, hold processed event IDs and one `AbortController` per running step. The function below chooses between `confirm` (ask the user) and `run` (execute the tool).

```typescript
function nextStep(call: ToolCall) {
  const state = states.get(call.id) ?? call.evaluated_permission;
  if (state === "ask") return confirm;
  if (call.type !== "agent.custom_tool_use" || state === "deny" || state === "closed") return;
  if (state === "allow") return run;
  return () => Promise.reject(new Error(`Not running ${call.id}: its permission is ${state}`));
}
```

**1. An `agent.mcp_tool_use` has permission `ask` and no entry in `states`.** The event's `evaluated_permission` applies, so the step is `confirm`.

**2. That call is allowed.** No step follows. The client executes only custom tools, and for `agent.tool_use` and `agent.mcp_tool_use` it merely answers an `ask`.

**3. A custom call was allowed, and a `user.custom_tool_result` with its ID arrives.** The state becomes `"closed"` through `custom_tool_use_id`, so nothing more runs. The matching field is `tool_use_id` on `agent.tool_result` and `mcp_tool_use_id` on `agent.mcp_tool_result`.

**4. A custom call carries an unrecognized permission.** The tool does not run. The rejection is logged and the process exits with code 1.

**5. A subagent's call is pending, and `session.thread_status_terminated` arrives for its thread.** The call is deleted by `session_thread_id`, since a call that the server closes may show only as a thread status. A `session.thread_status_idle` has the same effect unless its stop reason is `requires_action`.

**6. `session.deleted` arrives.** All of `calls` is cleared, as with `session.status_terminated`.